**Incident review: a 400 on the fourth turn of a chat**

*Setup.* A Python chat service on the Claude API gave Claude Opus 5.6 access to a remote MCP server through the MCP connector. In this beta feature Anthropic opens the MCP connection server-side, and the request goes to `client.beta.messages.create(...)` with a beta flag. The service used the minimal form on every turn:

```python
client.beta.messages.create(
    model="claude-opus-5-6", max_tokens=1024,
    betas=["mcp-client-2025-11-20"],
    mcp_servers=[{"type": "url", "url": "https://example/sse", "name": "example-mcp"}],
    tools=[{"type": "mcp_toolset", "mcp_server_name": "example-mcp"}],
    messages=[...],
)
```

*What happened.* Three turns succeeded. The server's owners then deployed a new tool, and the fourth request came back as a 400, although the chat service's own code had not changed.

*Cause.* Claude Opus 5.6 treats a change in an MCP server's tools as an edit to the conversation history, so the request that follows can fail. Claude Sonnet 5.6, Claude Fable 5.2 and Claude Mythos 5.2 behave the same way. The service had never pinned its tool list, which multi-turn code needs to do.

*Fix.* The team made three changes:

1. They replaced the flag with `betas=["mcp-client-2026-09-15"]` and sent it on every request, including the first.
2. They returned each assistant message exactly as received, keeping its `mcp_tool_listing` blocks in place.
3. They corrected a display function that read `content[0]`, which now skips `mcp_tool_listing` blocks.

The newer beta was an option because the service runs on the Claude API. It is also offered on Claude Models on Google Cloud (Anthropic managed), while other platforms need a different remedy.